Fatima is connecting a new invoicing service for the three people in #billing-desk. She doesn't want the credential active across Slack even briefly while she adjusts settings.

Claude Tag turns on the first credential added for a service on the **Claude's connectors** tab in all of Slack as soon as it is saved, so Fatima should avoid that route. Two other ways keep the credential out of other channels from the start.

One is to put it in a bundle, a group of access items, whose **Where it applies** list holds only #billing-desk.

The other starts from the channel's page. Under **Claude's access**, she clicks **Add** and selects **Connector**. On the dialog's **Connectors** tab, she selects the service under **Connect new** and clicks **Continue**. The credential she enters in the connect form is added to that channel only. To keep it confined, the channel should stay private.